Midway through a stream, the Claude API has not yet reported how many tokens Claude used to think. A handler that looks for `thinking_tokens` in early events will find nothing, and this is expected. The count lives in the `output_tokens_details` object, a breakdown of the billed `output_tokens`, and a streamed response with thinking delivers that object once, in the final `message_delta` event.